**Finding the right file on a newly assigned system**

A junior developer at a dental supply distributor is told to change one setting on the link that lets Claude call the warehouse's stock tools, but has no idea where that setting is kept. The link is a Claude Enterprise MCP tunnel, and a running tunnel stack is updated by editing its settings and then deploying them, with as few interrupted calls as possible.

The location depends on how the tunnel was installed:

| Install method | Edit here |
|---|---|
| Helm | `values.yaml` |
| `kubectl apply` | `values.yaml` |
| Argo CD | the values in the Application |
| Docker Compose | the `config/` directory |

Kubernetes installs therefore deploy edited values, and Docker Compose installs deploy edited config files. The edit is followed by that method's deploy step: an upgrade, a render and apply, a manual sync, or creating the containers again.